**Moving departments in waves**

With only two support technicians, a logistics company can't help all of its staff bring over their chats in the same week. Dieter, the admin, wants finance to go first and operations later as the company shifts from Claude Enterprise to Claude Desktop on 3P, the desktop app that sends inference through the company's chosen provider.

Rollout by group covers this. Using permission policies in the Enterprise Admin Console, Dieter turns on Claude.ai data import for one group at a time, starting with finance.

Overlapping membership needs a check. When a user is in several groups, only the highest-ranked policy that sets Claude.ai data import applies. For an analyst in both finance and operations, the outcome follows whichever policy that sets it is ranked higher.